When a Meta VR app shows deprecated API warnings, or when its SDK version needs updating, the Meta VR plugin in the Claude marketplace has an agent skill intended for the job. It moves apps to newer Horizon OS SDK versions and brings migration guides, a changelog and deprecated API replacements to that work. The name of this skill is `hz-api-upgrade`.